**Is Claude Sonnet 5's $2/$10 pricing still just an intro deal?**

No. On August 10, 2026, Anthropic announced in the Claude changelog that the introductory pricing of Claude Sonnet 5 had become the model's standard price. The rates stayed where they were: $2 per million input tokens and $10 per million output tokens. Input tokens are the units of text sent to the model, and output tokens are the units it generates in reply. The changelog entry was titled "Claude Sonnet 5 introductory pricing is now the standard price," and it said that the model "will stay" at those two rates.